**Q: In a Zoom Meeting SDK Custom UI app on Windows, I assume I can free the manager, the video container and the video elements in whatever order is convenient, as long as they all get destroyed. True?**

No. The Windows Custom UI example in the partner-built Zoom plugin of anthropics/knowledge-work-plugins lists this among its key gotchas: "Destroy order matters". The video elements go first, then the `ICustomizedVideoContainer` that holds them, then the `ICustomizedUIMgr`, which is the Custom UI manager. In the example's cleanup code, those three steps are these calls:

```cpp
pVideoContainer->DestroyAllVideoElement();
pCustomUIMgr->DestroyVideoContainer(pVideoContainer);
DestroyCustomizedUIMgr(pCustomUIMgr);
```

The example also destroys its screen-share render between the container and the manager, and it destroys the window last.